An agent for a board-game community site will run scripts that simulate dice odds. The server chart is installed on GKE, but nothing on the cluster can run those scripts yet.

Self-hosted Claude Managed Agents runs commands in sandbox pods, which a second Helm chart installs. Save this as `cma-values.yaml`, substituting your registry, the cluster's API endpoint and the `release` line from `cma-server-values.yaml`:

```yaml
release: 1.2.3
platform: gke
image:
  registry: us-docker.pkg.dev/my-project/cma
egress:
  mode: publicInternet
  clusterCIDRs:
    - 203.0.113.10/32
  cmaServer:
    pods:
      namespace: cma-server
      matchLabels:
        anthropic.com/role: server
    port: 8400
```

`egress.cmaServer` opens the path from sandboxes to your servers, and `clusterCIDRs` blocks the API endpoint. With `publicInternet`, sandbox code can send anything it can read to the internet, so agents that handle sensitive data or untrusted content need a narrower mode, chosen before installing. Apply the file with:

```bash
helm install cma kubernetes/chart --namespace cma -f cma-values.yaml --wait
```